During spring cleanup, a systems administrator named Ilse finds a leftover key-service entry that a colleague registered with their Claude organization as a trial. She has its identifier, and she wants to inspect that one entry and then remove it.

The Claude API's beta reference calls such an entry an external key config, and one path handles both steps. Get External Key retrieves a single config in the caller's organization by ID:

```
GET /v1/organizations/external_keys/{external_key_id}
```

Delete External Key deletes the config:

```
DELETE /v1/organizations/external_keys/{external_key_id}
```

Ilse substitutes the identifier for `{external_key_id}` in each request. Since only the method differs, she can run the `GET` to confirm that she has the right config and then repeat the path with `DELETE`.